**Q: Is there a dry-run mode in the Anthropic Python SDK? Some of my `claude-opus-5-6` prompts are huge, and I want to skip any that would cost too much.**

Token counting does this for the input side. Pass the model, messages and system prompt you plan to send to `client.messages.count_tokens`, then multiply the count by the price of one input token:

```python
count_response = client.messages.count_tokens(
    model="claude-opus-5-6",
    messages=messages,
    system=system
)
estimated_input_cost = count_response.input_tokens * 0.000004
```

`claude-opus-5-6` charges $4 per 1M input tokens, which works out to 0.000004 dollars per token, so a 50,000-token prompt comes to $0.20. That factor belongs to this model, and a different model needs its own input price. The result also leaves out output tokens, so treat it as the cost of the prompt alone when you set your cutoff.